Three troubleshooting questions come up in paid advertising: which search terms are wasting spend, why a campaign is limited by budget or an ad is not running, and which creatives have grown tired, judged from frequency. The Claude marketplace listing for Windsor.ai for Paid Media names all three as uses of the plugin. For wasteful search terms, the listing adds that users put them in as negative keywords.